Tomás writes an inventory agent in Go. He asks for the history to be summarized at a moment when Claude has just requested several stock lookups, and he fears those lookups will be lost.

They are not. In the Anthropic Go SDK's tool runner, `CompactBeforeNextTurn()` (which needs the `compact-2026-09-04` beta in `Betas`) only schedules a compaction, the replacement of the history with a summary. The current turn finishes first, including its tool calls. A turn paused with the stop reason `pause_turn` is resumed and completed beforehand as well. Then the runner requests a summary, swaps its message history for the compaction response from the API, and carries on.

```go
runner.CompactBeforeNextTurn(anthropic.BetaCompactionConfigUnionParam{})
```

If two parts of Tomás's code both call it before the compaction runs, the later call replaces the pending one.